# How to handle three common member requests in the Claude for Government admin portal

Each task below is done by a tenant administrator or organization owner on the **Config** page.

## Move Claude Desktop data to a new laptop

Members cannot do this until it is enabled, because **Export and import between computers** is off by default.

1. Confirm that members run Claude Desktop 6.6395.0 or later. Earlier versions ignore the setting.
2. Go to **Settings > Config > Product availability**.
3. Expand **Export and import between computers**.
4. Turn on its switch.
5. Click **Save changes**.

Members can then export their data to a zip file and import it on the other computer. Tell them that the zip file isn't encrypted.

## Pick a project folder in Claude Desktop

The folders a member may choose as a project folder come from **Allowed workspace folders**, under **Sessions and access**. Its default, **Any folder**, places no limit on the choice. If a member cannot select a folder, check whether it is on the list that applies to them. Subfolders of a listed folder are included.

## Attach a file or skip edit prompts in Claude for Microsoft 365

Look at the **Microsoft 365 features** card for the Excel, Word, and PowerPoint add-in. **Attach files to chat** governs attaching a file by picking, dragging, or pasting it. **Accept all edits** governs whether members can switch to having Claude make most edits to the open file without asking. Both are on unless an administrator has changed them. A member who has lost **Skip all permissions** may be seeing the result of **Accept all edits** being off, since turning it off turns off both.